A quality engineer inherits a test suite that several teams have added to over the years. Many tests look like duplicates, others seem to check nothing useful, and she cannot tell which ones are safe to remove.

The Scapegoat plugin for Claude includes a component called `test-audit` that addresses this. According to the plugin's marketplace listing, `test-audit` audits tests that already exist. It can work at three scopes: a diff, a file or a whole suite. Each test receives one of four verdicts:

- keep
- merge
- rewrite
- delete

Every verdict comes with the reason for it, so she can read why a test was marked for merging or deletion. The listing's stated aim is that a suite loses its noise. She could start with a single file to see the verdicts, then audit the whole suite.